# Design note: where Enterprise Admin Console hooks stop covering Claude Code

A rollout of Claude Code hooks (the `hooks` setting, Claude Code 2.1.336 or later) from the Enterprise Admin Console should account for these boundaries, among others.

**Developer choices.** Signing out, or starting `claude` with `--bare`, gives a developer Claude Code in the terminal without the organization's hooks. One measure closes both routes: require the sign-in with managed settings. Claude Code then rejects `claude --bare`. It also rejects a session on a cloud provider or a gateway when the developer isn't signed in.

**Existing managed settings.** Some computers already carry Claude Code managed settings. Where those settings don't name the organization, the console is ignored entirely by Claude Code in the terminal and in VS Code, and its hooks never run.

**Computers that don't accept the organization's commands.** Adding `hooks` to the JSON has a side effect on these computers. Claude Code stops using the organization's connection there, and it doesn't start unless the developer or the computer sets a provider. Check for such computers before saving the first hook.

**Claude Desktop.** From Claude Desktop 19.56994.0, the hooks run in Code sessions on the developer's computer. SSH sessions, WSL sessions, tasks, and chats are not covered. A computer with Claude Code managed settings must meet two further conditions before the hooks run in Code sessions. Its settings need this entry:

```json
{
  "parentSettingsBehavior": "merge"
}
```

They also must not set `allowManagedHooksOnly` to `true`.